# Decision guide: will `/login` fix this Claude Code authentication error?

The `/login` command renews the saved login. It helps only when that saved login is the credential that failed, so identify the credential first.

**Yes, for an invalid saved login.** `OAuth token revoked · Please run /login` and `Please run /login · API Error: 401 OAuth access token has expired ...` mean that the saved login is no longer valid. Run `/login` at the Claude Code prompt.

**Not alone, if `CLAUDE_CODE_OAUTH_TOKEN` is set.** Those two messages also appear when the long-lived token in this variable expires or is revoked. `/status` then shows an `Auth token` row reading `CLAUDE_CODE_OAUTH_TOKEN`, and Claude Code continues to send that value after a 401 instead of using a stored login. Restart with a new token from `claude setup-token`, or unset the variable before running `/login`.

**No, if an approved API key is active.** For `401 Invalid authentication credentials`, look in `/status` for an `API key` row that isn't marked as not in use. That approved `ANTHROPIC_API_KEY` outranks the login. Rotate it in the Claude Console, or return to the subscription with `unset ANTHROPIC_API_KEY` (PowerShell: `Remove-Item Env:ANTHROPIC_API_KEY`).

**No, if an LLM gateway sent the 401.** When `ANTHROPIC_BASE_URL` points at a gateway, the words after `401` are the gateway's rather than Anthropic's. Correct the credential that the gateway expects.

**No, if the host app is signed out.** A session hosted by the Claude desktop app or an IDE can lose its Remote Control connection with this line: `Remote Control stopped — the app running this session is signed out of Claude. Sign in there, then turn Remote Control back on`. Sign in to that app again, then switch Remote Control back on inside the app.